**Briefing in questions and answers: the Jaz Accounting plugin**

*What is it, and where is it listed?*
Jaz Accounting is offered as a plugin on the Claude marketplace, at claude.com/marketplace/plugins/jaz-accounting, under the tagline "Fastest way to manage money".

*Who is it for?*
In the words of its listing, it is "Built for accountants, finance teams, and the businesses they serve."

*How many operations does it offer?*
The listing gives the number as 358 and says all of them can be reached.

*Are all 358 loaded when the extension starts?*
No. According to the listing, the extension presents just 3 meta-tools and brings in the operations a user needs on demand.

*Why does that matter?*
Context is the text a model holds in view during a task, and tokens are the units it is commonly counted in. The listing says on-demand loading means the extension "costs about 600 tokens of context instead of 78KB."

*Which tools deal with accounts?*
Five of the tools named on the marketplace page do. `list_accounts` and `search_accounts` carry names for finding accounts, `create_account` and `update_account` for adding and changing them, and `bulk_upsert_chart_of_accounts` refers to the chart of accounts, which is the list of accounts a business keeps its books in.

*Are there tools not tied to one kind of financial record?*
Two names at the top of the tool list fit that description: `get_organization` and `get_my_context`.